Viewers looking for a technical deep dive on Agent Skills for Claude can watch a session led by Marius Buleandra, a former YC founder who works on the Applied AI team at Anthropic. The recording can be watched on demand, and its full title is "Agent Skills: Transform Claude from Assistant to Specialized Agent."